**Q: `allowed_callers` and `strict` on Claude custom tools. Valid values?**

Both are optional fields of a custom tool (`BetaTool`) in the Claude beta Messages API.

`allowed_callers` is an array, and each item is one of four strings: `"direct"`, `"code_execution_20250825"`, `"code_execution_20260120"` or `"code_execution_20260521"`.

`strict` is a boolean. When it is true, schema validation is guaranteed on tool names and inputs.

Here is a tool definition that sets both:

```json
{
  "name": "lookup_order",
  "input_schema": {"type": "object"},
  "allowed_callers": ["direct", "code_execution_20260120"],
  "strict": true
}
```

Only `name` and `input_schema` are required on a custom tool, so either of these two fields can be omitted.